Ragnhild, a platform engineer, has prepared a Linux VM with a dedicated `agent-proxy` account, certificates, a systemd unit and a saved key file. She now needs the proxy program itself and is hunting for a package to install.

For the self-hosted Agent Proxy (public beta), Claude Code fetches the program. She opens her own terminal on the VM and runs the download as the proxy's account, spelling out the full path of that account's `claude` and the path of the key file:

```bash
sudo -u agent-proxy -H /var/lib/agent-proxy/.local/bin/claude self-hosted-agent-proxy download --key-file /etc/agent-proxy/agent-proxy-key
```

One condition comes before this. If the VM reaches the internet through an egress proxy, the egress proxy settings must be set before she runs the download command.